A workshop instructor demonstrates Claude Code on a projector with a trace viewer open beside it. After each request, the class waits a few seconds for the timeline to appear, and she fills the gap by refreshing the page.

The wait comes from batching. Claude Code's beta tracing exports spans, the timed records of each operation, in batches, and `OTEL_TRACES_EXPORT_INTERVAL` sets the interval between those exports. The value is in milliseconds and the default is 5000, or five seconds. For the demonstration she can shorten it to one second:

```bash
export CLAUDE_CODE_ENABLE_TELEMETRY=1
export CLAUDE_CODE_ENHANCED_TELEMETRY_BETA=1
export OTEL_TRACES_EXPORTER=otlp
export OTEL_TRACES_EXPORT_INTERVAL=1000
```

A value of `10000` would instead stretch the interval to ten seconds.